Mid-conversation system messages, the `{"role": "system", ...}` entries that supporting models accept inside the Claude API `messages` list, have a rule about what precedes them. Each must follow a user message, or an `assistant` message that ends in server-tool use. Such an entry cannot be `messages[0]`. This Python list for the Anthropic SDK meets the rule:

```python
messages = [
    {"role": "user", "content": "How do I read a JSON file?"},
    {"role": "system", "content": "Terse mode enabled - keep responses under 40 words."},
]
```